A few weeks with a small team, instead of the years of engineering effort the company had expected, is how long some work took Asana once it used AI. This claim, along with the statement that AI catalyzed how fast Asana can build features to help customers, appears in Anthropic's customer story on Asana. It was made by Eric Pelz, the company's Head of Technology for AI.